The scopes `read:compliance_user_data` and `delete:compliance_user_data` give a Compliance Access Key broad power in the Compliance API. With the first, the key can read all chats, files, projects and session transcripts in each organization it covers, even content the primary owner has never seen. With the second, the key can delete chats, files, projects and code artifacts, and the deletion is permanent.